Drivers talking to an in-car voice assistant often interrupt it mid-sentence. The app stops reading the reply from `claude-haiku-4-5-20251001` at once and wants to send the driver's new request straight away.

When the conversation runs through the SDK helper for message threads, the beta feature that stores a conversation on the server between turns, walking away from a stream isn't enough. Code that stops reading early has to end the stream so that the thread is free for the next turn. The step depends on the language:

- **Python:** leave the `with` block.
- **TypeScript:** leave the loop or call `abort()`.
- **Go:** call `Close`.
- **Java, Ruby, and PHP:** call `close()`.
- **C#:** dispose of the enumerator, which leaving `await foreach` does.

The helper records a response when the stream reaches `message_stop`, so replies that nobody interrupts should be read to their end.